Claude Code agent teams should be scaled up under one condition only: the work benefits from having teammates work simultaneously. Teammates are the independent Claude Code instances that a lead session coordinates, and the feature is experimental and disabled by default. A larger headcount is not automatically a better team, since three focused teammates often outperform five scattered ones.